Marta runs a regional hiking blog, and her brother Tomás reads other people's shared Claude conversations. Both have a complaint and assume it goes to the same place. Marta wants her trail pages kept out of answers Claude builds from searching the web, while Tomás has found something troubling in a chat someone posted publicly.

Anthropic treats these as two separate kinds of content control. As a site owner, Marta can control what shows up in Claude outputs that use web search. Tomás, as a user or member of the public, can report problematic content that another user shares publicly, and he could equally report problematic content that he receives in a Claude output himself. Each type of concern has its own reporting route: Marta uses site measures such as removing content or disallowing Anthropic's bots, and Tomás uses the "report" button on the shared content.